A developer maintaining a plant-care chatbot is writing an internal overview of the Claude features the product uses. He has reached trace export and wants to describe accurately how its data is retained.

OpenTelemetry export from the Claude API, which sends spans (records of model requests and tool uses) to an observability platform, is eligible for zero data retention (ZDR). His overview should keep these conditions:

- Restrictions apply to Covered Models.
- A span has the same ZDR eligibility as the feature that produced it, so he checks each feature the chatbot uses.
- HIPAA organizations can export metadata.
- Spans produced by the SDK travel directly from the application's environment to its exporter.

After delivery, the chosen observability service holds the data outside Anthropic, under that service's own retention and access controls.